**Bedrock logging feature in AWS SDK package 0.6.0 (TypeScript)**

Version 0.6.0 of the AWS SDK package in Anthropic's TypeScript SDK repository, `anthropic-sdk-typescript`, was released on 2026-06-30. Its one feature was scoped to Bedrock: it passed the client logger to the AWS credential provider chain. The client logger is the logger belonging to the SDK client, and the credential provider chain is the AWS mechanism that looks up credentials.